**Does a mid-session blocklist change reach only the main thread, or the subagent threads that already exist too?**

All of them. When you update the tools of an idle Claude Managed Agents (beta) multiagent session, every thread applies the new `allowed_domains` or `blocked_domains` lists for `web_search` and `web_fetch` from its next turn.

The update leaves one thing untouched: the own lists of agents in the `predefined_agents` list of `subagents`. Those remain as each agent's definition set them when the session was created, and they are enforced together with the updated lists. A host that you newly block is therefore blocked for those agents as well, while a host that you newly allow stays out of reach for a listed agent whose own `allowed_domains` doesn't cover it.